**Verified domain, no identity provider connected**

A Claude for Government tenant can have its email domain verified before single sign-on is set up. Members sign in through the agency's identity provider, so in that state they are stopped with the message "Single sign-on isn't configured for your organization yet." Connecting a provider that supports SAML 2.0 or OpenID Connect (OIDC) resolves the error. The emailed link is available to two kinds of people: tenant administrators and Primary Owners.